Browser memory that keeps climbing in a Zoom Meeting SDK Web app points to event listeners that were never removed, missing cleanup when a component unmounts, or more than one SDK instance. Those are the causes that the Zoom plugin's common-issues guide in anthropics/knowledge-work-plugins lists for memory leaks, and its remedy is automatic cleanup, turned on by passing `leaveOnPageUnload: true` when calling `ZoomMtg.init()`.

```javascript
ZoomMtg.init({
  leaveOnPageUnload: true,
});
```